Marisol runs a night-shift monitoring desk for a tutoring company, and her logs show the live event feed from Zoom dropping with four-digit numbers attached. She wants to know which drops need action.

The Zoom plugin, a partner-built plugin in Anthropic's knowledge-work-plugins GitHub repository, lists five common close codes in the connection reference of its websockets skill. A close code is the number reported when a WebSocket connection ends.

| Code | Meaning | Action |
|---|---|---|
| 1000 | Normal closure | Clean shutdown |
| 1001 | Going away | Server shutting down, reconnect |
| 1006 | Abnormal closure | Network issue, reconnect |
| 1008 | Policy violation | Check token validity |
| 1011 | Internal error | Server error, retry later |

For Marisol, 1001 and 1006 mean reconnecting, 1008 points at the access token, 1011 means trying again later, and 1000 is a clean shutdown.